When someone asks to "make a video of my app", one component in the Claude marketplace is described as the thing to use. Its description covers seven kinds of web app video: demos, tutorials, walkthroughs, promos, onboarding videos, launch videos and videos for a pitch deck. The component is named screenbrowser, it belongs to the Screen Browser plugin, and it does the recording with Screen Browser.